**Checking a target's numbers in diligence**

Reviewing a target company's finances means looking at revenue and EBITDA adjustments in a quality of earnings (QoE) review, setting normalized working capital against actual, identifying debt and debt-like items, and separating maintenance capital expenditure from growth capital expenditure. It also takes in tax structure and exposure, audit history and accounting policies, and pro forma adjustments for run-rate and synergies. These items form the Financial Due Diligence workstream of the dd-checklist skill, part of the private-equity plugin in Anthropic's GitHub repository anthropics/financial-services.